German federal case law (German RIS), other case law, USPTO PTAB decisions, non-patent literature and telecom standards documents are not patents, yet all of them can be searched from Claude. The tool that makes these sources available is the connector from DeepIP, the AI patent intelligence platform listed in the Claude marketplace, which offers them in addition to its patent search.